**Q: What should my prompt include so Claude's NDA review is something I can verify line by line?**

In your playbook project, attach the draft and ask for each piece explicitly:

```
Review the attached counterparty NDA against the playbook in this project. Start with a recommendation: sign as is, sign with changes, or escalate.

For each playbook position, quote the clause with its section number, say whether the draft meets our position, and rate the risk high, medium, or low. Where it deviates, give our fallback wording and one plain-English line for the deal team.

Where no clause addresses a position, write "no clause found" and name the sections you read. List what needs a lawyer's decision. End with your sources and assumptions.
```

Quotes and section numbers let you trace each point, and stated assumptions show where context may be missing.